The beta header `output-300k-2026-03-24` raises the output limit to 300k tokens on the Message Batches API. For Claude Sonnet 5, that compares with 128K tokens on the synchronous Messages API. The other models that support the header are Claude Opus 5.5, Claude Opus 5, Claude Sonnet 5.5, Claude Haiku 5.5, Claude Opus 4.8, Claude Opus 4.7, Claude Opus 4.6 and Claude Sonnet 4.6.